**Q: I've wrapped plenty of REST APIs, so I expect creating an Anthropic telemetry destination is a POST and editing one is a PATCH or PUT. Is that how the Go SDK does it?**

Only the first half is right, because both operations use POST. In anthropic-sdk-go, the beta method `client.Beta.Organization.TelemetryDestinations.New` creates a destination through POST /v1/organizations/telemetry_destinations. `Update` changes an existing one through POST /v1/organizations/telemetry_destinations/{destination_id}.

```go
var newParams anthropic.BetaOrganizationTelemetryDestinationNewParams // fill in before calling
created, err := client.Beta.Organization.TelemetryDestinations.New(ctx, newParams)

var updateParams anthropic.BetaOrganizationTelemetryDestinationUpdateParams // fill in before calling
updated, err := client.Beta.Organization.TelemetryDestinations.Update(ctx, destinationID, updateParams)
```

Each returns `*anthropic.BetaTelemetryDestination` and an `error`. After the `context.Context`, `Update` needs the `destinationID` string, while `New` takes no ID argument.